The "your plugins" list at claude.ai/customize/plugins/yours is where people using claude.ai or the Claude desktop app manage the Claude plugins they have installed. A plugin is a package of skills, MCP connectors, commands and agents added as one unit. From this list you can turn a plugin off, remove it, update it, or disconnect its connectors. The same list opens from **Settings > Plugins**, or from **Customize > Plugins** when the sidebar shows **Customize**. It also includes plugins that other people share with you.